**Q: I committed `"enabledPlugins"` with a `true` to our repo for a plugin that has an external source. Shouldn't Claude Code fetch it for everyone who clones?**

It won't fetch it on the strength of the project's `.claude/settings.json` alone. Claude Code fetches a plugin with an external source only when one of these four places sets it to `true`:

- your user settings (`~/.claude/settings.json`)
- a `.claude/settings.local.json` that git doesn't track
- the `--settings` flag
- managed settings

Committing `.claude/settings.local.json` doesn't get around this, since that file counts only when it's untracked. Teammates can install the plugin themselves from a shell in the project:

```shell
claude plugin install <name>@<marketplace> --scope project
```